**A first Claude response through LanguageModelSession**

Getting an answer from Claude in Apple's Foundation Models framework takes a session, a call to `respond(to:)` and a read of `response.content`:

```swift
let model = ClaudeLanguageModel(
  name: .sonnet5,
  auth: .apiKey(ProcessInfo.processInfo.environment["ANTHROPIC_API_KEY"] ?? "")
)
let session = LanguageModelSession(model: model)
let response = try await session.respond(to: "Plan a 4-day trip to Buenos Aires.")
print(response.content)
```

This Swift code reads an API key from the `ANTHROPIC_API_KEY` environment variable, a kind of credential meant for simulator development. The object that makes the session talk to Claude is `ClaudeLanguageModel`, the entry point of the beta package `ClaudeForFoundationModels` (OS 27 betas). The file imports both `FoundationModels` and `ClaudeForFoundationModels`.